# Design of a Python measurement script for Claude API cost changes

**Purpose.** The script scores one configuration against a frozen set of roughly 20-30 real requests, taken from production logs or written by hand. No configuration gets a different set. That size supports keeping or reverting a single lever; the production cutover needs about fifty cases.

**Shape.** `call_app`, `passes` and `cost_of` are the project's own helpers. `call_app` sends a request to the Claude API and returns the response.

```python
def run(config, frozen_inputs):
    rows = []
    for request in frozen_inputs:      # sequential, one at a time
        response = call_app(request, config)
        rows.append({
            "output": response,
            "usage": response.usage,
            "passed": passes(request, response),
        })
    pass_rate = sum(r["passed"] for r in rows) / len(rows)
    cost_per_task = sum(cost_of(r["usage"]) for r in rows) / len(rows)
    return rows, pass_rate, cost_per_task
```

A sweep calls `run` once per configuration. These are billed calls, so estimate inputs × configs × baseline cost per task beforehand.

**Comparison target.** Every lever is one diff, which keeps reverts clean and effects attributable. After a diff, run the eval that covers the affected traffic class and set both numbers beside those of the previously kept configuration. The baseline is the reference for the first lever only.

**Prompt caching runs.** The loop is sequential on purpose. For a caching change, compute cost from `rows[1:]`, leaving out the first request, which meets a cold cache. Without a warm cache the 1.25x writes outweigh everything else and the improvement is misread as a cost increase.

**Production side.** An application that never records usage should begin logging `response.usage`. This counts as a free win (a change that does not lower output quality), and it is how later levers get measured if the usage and cost reports are out of reach.